`json.dumps()` in Python and `JSON.stringify()` in TypeScript are how the tools below return structured data through the tool runner, the beta helper in Anthropic's SDKs that executes tools Claude calls. A JSON object has to be encoded as a string first, and the same goes for a number. The returned string becomes a single text content block.

```python
return json.dumps({"temperature": "20°C", "condition": "Sunny"})
```

```typescript
return JSON.stringify({ temperature: "20°C", condition: "Sunny" });
```